**We grade 50,000 essays against one shared rubric, and results aren't urgent. What's the cheapest way to structure that on Claude?**

Combine the Batch API with prompt caching. The Batch API handles large volumes of requests asynchronously and takes 50 percent off both input and output tokens; Claude Sonnet 5.6, for instance, drops from $2 / $10 to $1 / $5 per million input / output tokens. Prompt caching reuses a previously processed part of the prompt, here your rubric, and its multipliers stack with the batch discount. Cache writes cost 1.25x or 2x base input depending on duration, while the cache read multiplier ranges from 0.025x to 0.1x by model. Fast mode is not available with the Batch API.